**I found the endpoint that lists a plugin's shares. Can I POST or DELETE against the same path to grant or revoke a share from my admin script?**

No. Shares are read-only in the Claude Plugins API, which is available to Claude Enterprise organizations. `GET /v1/organizations/plugins/{plugin_id}/shares` (List Plugin Shares) lets your script read them, but giving a share and withdrawing one both happen in claude.ai, where members do it themselves.

The giver is also fixed. Every share in the list was given by the Plugin's `owner`, the member who owns that Plugin. If your script finds a share that should not exist, the change has to be made in claude.ai and not through this API.